Zoom Mail plugins, the apps that the Zoom Apps SDK lets developers run inside the Zoom Mail tab, have five use cases listed in the Zoom Mail reference of the partner-built Zoom plugin for Claude. Email Templates inserts pre-built templates. Signature Manager provides dynamic email signatures. Meeting Links auto-inserts Zoom meeting links. CRM Integration pulls contact info into emails. Translation translates email content.